`parameter_metadata.json` is requested by the `sim_finalize` prompt of the Clinical Trial Forecast skill in anthropics/life-sciences. Its shape is:

```
{ "<param_id>": {...} }
```

It covers every entry of `params.json` (parameters, failure modes, scenarios, design constants) and every numeric constant hard-coded in `simulate.py` that affects the result. Each entry carries `display_name`, `description`, `category`, `type`, `distribution` (as implemented), `base_value`, `low` and `high` (the 90% interval or admissible range), `is_key`, `evidence`, `sensitivity` and `code_ref`.